# Worked example: joining a full-page Zoom meeting from a website

A developer wants visitors to join a Zoom meeting from her site. She follows the `build-zoom-meeting-sdk-app` skill in the partner-built Zoom plugin (anthropics/knowledge-work-plugins).

She does not want to build a meeting interface from scratch, which is what the Zoom Video SDK involves. The Zoom Meeting SDK takes Zoom's UI as its base and allows customization on top, so she chooses it.

From the Zoom Marketplace she obtains two credentials, an SDK Key and an SDK Secret. Joining also needs a signature, which is a JWT (JSON Web Token) signed with the SDK Secret. The skill warns never to expose the secret in client code, so her server generates the signature.

She uses Client View, the full-page Zoom UI exposed through the `ZoomMtg` object. Since that view occupies the entire page, the skill advises hiding her own interface at meeting start. She tags the root element and the body with `meeting-active` in the `ZoomMtg.init` success callback:

```javascript
ZoomMtg.init({
  leaveUrl: window.location.href,
  patchJsMedia: true,
  disableCORP: !window.crossOriginIsolated,
  success: function() {
    document.documentElement.classList.add('meeting-active');
    document.body.classList.add('meeting-active');
    ZoomMtg.join({
      sdkKey: 'YOUR_SDK_KEY',
      signature: 'YOUR_SIGNATURE',  // Generate server-side!
      meetingNumber: 'MEETING_NUMBER',
      userName: 'User Name',
      passWord: '',  // Note: camelCase with capital W
      success: function(res) { console.log('Joined'); },
      error: function(err) { console.error(err); }
    });
  },
  error: function(err) { console.error(err); }
});
```

Her site's interface sits in an element with the class `your-app`, so her stylesheet gains these rules:

```css
body.meeting-active .your-app { display: none !important; }
body.meeting-active { background: #000 !important; }
```

Once initialization succeeds, her interface is hidden and the body background is black.